A text-only interaction limits Claude to reading and writing text. Far more becomes possible once Claude can act in a desktop computer environment, where it reaches websites, desktop applications and tasks that depend on visual navigation. Anthropic's tools for making that jump are called Computer Use, and the access they provide to a desktop and its visual interfaces is the reason they expand Claude's reach so much.